**Case 17 was passing, and now it isn't. How do I find the round where it slipped?**

*Five rounds into hill-climbing our Claude app's eval, and I'd rather not diff every results file.*

Open `trajectory/scores.tsv` in the loop's working directory, by default `.claude/hillclimb/<flow>/`. It has one column per round, and each value is a case's mean on the primary metric. Find case 17 and read across until the number drops.

You don't write or maintain this file. The report builder derives it, and both the full and the lite versions of the builder do so. Since it tracks only the primary metric, go to that round's `results.jsonl` if you need the other grades for the case.